An engineer at a car-rental company is writing a Go command-line tool to manage the containers of partner logins used by its booking agent on Claude Managed Agents. Before naming subcommands, he wants the full list of what can be done to such a container.

The container is called a vault: a store of credentials that Anthropic manages for the developer, attached to sessions via `vault_ids`. The Managed Agents API (beta) offers six vault operations, each with a Go SDK method under `client.Beta`:

| Operation | Request | Go method |
| --- | --- | --- |
| CreateVault | `POST /v1/vaults` | `Vaults.New` |
| ListVaults | `GET /v1/vaults` | `Vaults.List` |
| GetVault | `GET /v1/vaults/{vault_id}` | `Vaults.Get` |
| UpdateVault | `POST /v1/vaults/{vault_id}` | `Vaults.Update` |
| DeleteVault | `DELETE /v1/vaults/{vault_id}` | `Vaults.Delete` |
| ArchiveVault | `POST /v1/vaults/{vault_id}/archive` | `Vaults.Archive` |

Six subcommands cover them all. The individual secrets inside a vault have their own endpoints under `/v1/vaults/{vault_id}/credentials`.